A `github_repository` resource places a repo on disk for a Claude Managed Agents session. It takes the URL, optionally `mount_path` and `checkout`, and its token is supplied at session setup. The mount is filesystem-only, so opening a PR also needs the GitHub MCP server. A `file` resource seeds an individual file, which is first uploaded through the Files API and then attached:

```
{type: "file", file_id, mount_path}
```

Files attached this way are read-only.